**Foundry user here. After I compact on demand, is the thinking in my most recent turns garbage?**

No, provided that your model is supported there. On-demand compaction (beta `compact-2026-09-04`) has an append-only form in which the thinking blocks in the turns you keep remain valid. The compaction request carries this field, and the beta header goes on it and on every request that carries the resulting block:

```json
"compaction": {"type": "summarize"}
```

Microsoft Foundry is one of five platforms with this form. The others are the Claude API, Claude Platform on AWS, Google Cloud Vertex AI and Claude in Amazon Bedrock (`bedrock-mantle`). Each platform supports its own set of Claude models, so confirm that your model is listed for Foundry before relying on it.